Where should the retry happen after Claude Opus 5.6's safety classifiers decline a request? Whatever the answer, the target comes from three permitted models: `claude-opus-5-5`, `claude-opus-5`, and `claude-opus-4-8`. Keeping the retry in the application, through your own code or the SDK middleware, is client-side fallback, and fallback credit (beta) applies to the permitted models there. Leaving it to the server on a supported platform is server-side fallback, a beta feature.